Precise-looking details in generated marketing text are not necessarily facts from the input. A water bottle description in one Claude Cookbook sample run carried a brand name, a model number, a list of certifications and carbon-footprint numbers, none of which appeared in the request. The worker LLMs produced them as illustrative copy, so they should not be read as real product information. That run belongs to the Python orchestrator-workers tutorial published December 19, 2024, and the invented name was "EcoFlow Pro".